**Will Anthropic still watch for unusual usage once we host Claude Managed Agents ourselves?**

No, on self-hosted Claude Managed Agents that duty is yours. The security model for self-hosted sandboxes, where Anthropic runs the service, also applies here, but whatever it assigns to Anthropic becomes your responsibility. That includes securing the server, hosting memory stores, and detecting unusual usage. Treat those three as examples, and read every Anthropic duty in that model as your own.

The model differs in one more way. For self-hosted sandboxes it suggests a separate workspace and environment per trust boundary, whereas self-hosted Managed Agents needs a separate deployment (servers, database, and sandboxes) for each trust level.